**Troubleshooting: a `system` role inside Claude API `messages`**

A mid-conversation system message is a `{"role": "system", ...}` entry placed in the `messages` list to deliver an operator instruction during a conversation. These checks apply when sending one with the Anthropic Python SDK.

**Symptom: a 400 error reading `role 'system' is not supported on this model`.** The feature is gated by model, and the chosen model lacks it. Select a model that supports mid-conversation system messages. A beta header is not the missing piece, because the feature needs none.

**Check what comes before the entry.** It cannot open the list as `messages[0]`. Its predecessor must be a user message or an `assistant` message whose ending is server-tool use.

**Check what comes after the entry.** Two arrangements are permitted: the system entry ends the list, or an `assistant` turn follows it. A user message directly after it breaks the rule. When the conversation continues, placing the assistant's reply right after the system entry satisfies this.

**Compare with a valid request.** Here `history` is the earlier conversation, `user_message` the latest input and `STABLE_SYSTEM` the cached system prompt, which is not edited:

```python
response = client.messages.create(
    model=MODEL_ID,  # a model that supports the feature
    max_tokens=16000,
    system=[{"type": "text", "text": STABLE_SYSTEM, "cache_control": {"type": "ephemeral"}}],
    messages=history + [
        {"role": "user", "content": user_message},
        {"role": "system", "content": "Terse mode enabled - keep responses under 40 words."},
    ],
)
```